**Annotated code: plain-language alerts for failed dreams**

An alert that says only "dream failed" sends someone digging. The Python helper below translates the `error.type` string of a failed dream into a sentence. Dreams are a research preview feature of Claude Managed Agents on the Claude API: each is an asynchronous job that takes a memory store and 1 to 100 past sessions as inputs and writes a separate output store.

```python
EXPLANATIONS = {
    "timeout": "The pipeline ran past its runtime budget.",
    "internal_error": "The pipeline failed for an unclassified reason.",
    "memory_store_org_limit_exceeded":
        "The organization hit its memory-store cap while working storage was provisioned.",
    "input_memory_store_too_large":
        "The input store is over the pipeline's size limit.",
    "input_memory_store_unavailable":
        "The input store was archived or deleted after the dream was created.",
    "input_session_unavailable":
        "An input session was deleted after the dream was created.",
}

def explain(error_type):
    return EXPLANATIONS.get(error_type, f"Unrecognized dream error: {error_type}")
```

**The fallback is required.** These six types are not an exhaustive set, so a direct dictionary lookup could crash on a new value.

**`internal_error` and the fallback differ.** The former is a value the platform reports for a failure it did not classify; the latter covers strings this table lacks.

**Two entries mention limits, on different things.** One concerns the organization's cap on memory stores, and the other concerns how large a single input store is.

**The two `unavailable` entries trace back to changes made outside the dream.** A dream never deletes or modifies its own inputs. While it is `pending` or `running`, an attempt to archive the dream returns 400, but that guard does not extend to its stores. Note the asymmetry: for the input store both archiving and deleting trigger the error, whereas the session error is defined for deletion. Leave all inputs in place until the dream ends.